At an international conference platform, presenters need a way to tell the captioning system which language is coming out of their mouths. The engineer building the presenter screen with the Zoom Video SDK for Web finds the method in the live transcription guide of the Zoom plugin for Claude: `setSpeakingLanguage`, called on the transcription client, sets the language the user is speaking.

The argument is a value of `LiveTranscriptionLanguage`, which is imported from the `@zoom/videosdk` package. For a presenter who speaks English the code is:

```javascript
import { LiveTranscriptionLanguage } from '@zoom/videosdk';

await transcriptionClient.setSpeakingLanguage(
  LiveTranscriptionLanguage.English
);
```

Here `transcriptionClient` is the object obtained from `client.getLiveTranscriptionClient()` after the session is joined. The call is awaited, and it concerns the spoken language only; translating captions uses a different method.